`completed` results without `content` pass the Claude Messages API's checks when they end an async tool call, meaning a call first answered with `status: "running"`. Acceptance hides a pitfall. Claude might respond by calling `wait`, the tool it uses when it has nothing to do or say until a result arrives, expecting more output. A final result with short `content`, for example `Job 12 has finished.`, is the recommended way to end the call.